**How could files leak from a Managed Agents session over the network?**

*Open network on my agent's environment. What's the risk, and what do I change?*

An open network lets data out. In Claude Managed Agents (beta), `bash` runs in the sandbox, and a `bash` command could post a file to an outside host.

Two controls apply to this risk. The first is limited networking on the environment, which restricts the hosts that the sandbox can reach. The second is the domain list for the `web_fetch` tool, which runs on Anthropic's servers and has its own list of domains. These settings reduce the risk of data leaving, but they do not remove it.